"Unknown named parameter" appears in the error log of a wedding-planning site right after a dependency update. The site's PHP code builds text blocks for Claude Managed Agents (beta), and the update brought in the PHP SDK for Claude API version `2026-10-21`.

The culprit is a leftover `type:` argument. On classes whose required `type` has only one possible value, `with()` has stopped accepting it, because the property now defaults to that value. Removing the argument clears the error:

```php
// Before
ManagedAgentsTextBlock::with(text: 'Hello Claude!', type: Type::TEXT);

// After
ManagedAgentsTextBlock::with(text: 'Hello Claude!');
```

Calls written with positional arguments deserve a separate review. With `type` gone from the parameter list, every argument that followed it moves up one position, so the old type value has to be taken out of those calls as well.